Rafael inherited a fleet of runners built on an older image. Every session on them dies immediately with this message:

```
You cannot dynamically configure MCP servers when an enterprise MCP config is present
```

The fleet serves a Claude Code self-hosted environment, a public beta on Team and Enterprise plans that runs cloud sessions on the organization's own hosts. Those hosts carry the enterprise managed MCP file, `managed-mcp.json`, found at `/etc/claude-code/managed-mcp.json` on Linux.

Before Claude Code v2.1.229, sessions on a runner host with that file exited at startup with exactly this error. From v2.1.229 on, Claude Code skips the MCP servers that Anthropic's control plane delivers, including claude.ai connectors, apart from a few exceptions. Rafael checks the Claude Code version in his image and moves to v2.1.229 or later. He should then expect the delivered servers to be skipped while the file remains on the host.